New spans showing up among an app's exported traces after an upgrade of Anthropic's TypeScript Bedrock SDK, together with trace context headers on requests, come from the native OpenTelemetry support introduced on 2026-10-14. The spans appear when the app has registered a global tracer provider, and the headers are supplied by the global propagator. To turn the behavior off, set `ANTHROPIC_OPEN_TELEMETRY=false` or give the client `openTelemetry: false`. The release responsible was `@anthropic-ai/bedrock-sdk` 0.35.0.